The formats skill is a canvas-format reference for designs made with CoDesign, a plugin in the Claude marketplace. It is organized as one file per screen or print format. Among the formats named in its description are `ig-post`, `ig-square`, `ig-story`, `tiktok`, `yt-shorts`, `widescreen`, `linkedin-post`, `x-post`, `youtube-thumbnail`, `deck` and `poster`.